The UK Department for Education sponsors an independent body, funded with public money, whose free teaching resources for England's national curriculum can be connected to Claude. That body is Oak National Academy. Its public funding, its independence and its departmental sponsor are all stated in the Claude marketplace listing for the Oak National Academy connector.